`uiState.get` fetches a UI state by its state ID in the UI State and Components Specification of the email-agent demo, located in the anthropics/claude-agent-sdk-demos repository. UI state is persistent application data held in a database, and the generic parameter `T` types what comes back. If no state exists for the given ID, the TypeScript method's promise resolves to null.

```typescript
uiState.get<T>(stateId: string): Promise<T | null>
```